A contracts manager who also handles hiring paperwork dislikes setup forms that bury five requests inside a single numbered item. He wants to know whether configuring the employment-legal plugin, part of anthropics/claude-for-legal, will feel the same.

The plugin's `cold-start-interview` skill sets a limit on this. Its rule is "Never ask more than 2-3 questions in one turn," and it defines a question as an answerable prompt, counting subparts. One question with 5 subparts therefore counts as 5 questions and exceeds the limit. The skill gives Claude a practical test: can the user answer without scrolling? If the questions do not fit on one screen, there are too many. Where possible, Claude is told to prefer structured tap-through questions, because they require neither scrolling nor typing.